Claude Haiku 4.5 with thinking on can cause misses in the advisor model's cache even when nobody configured context editing for the Claude API's beta advisor tool. Earlier Haiku models, Sonnet models before Claude Sonnet 4.6 and Opus models before Claude Opus 4.5 behave the same way. Claude Haiku 5.5, Claude Sonnet 4.6 and later, Claude Opus 4.5 and later, and Claude Fable and Claude Mythos models retain all thinking turns by default. The older group's `clear_thinking` default is `keep: {type: "thinking_turns", value: 1}`, and setting `keep: "all"` preserves cache stability.